**Q: I set `bill_to` to the user profile option on a Claude API request and expected that to be enough. Why does it say a profile is required?**

That setting says to bill a user profile, but it doesn't say which one. The Messages API (`POST /v1/messages`) returns HTTP 400 with `user_profile_required` when a request sets `billing_policy.bill_to` to `"user_profile"` and names no user profile.

Keep the setting in the body:

```json
{"billing_policy": {"bill_to": "user_profile"}}
```

Then name the profile to bill by sending its ID in the `anthropic-user-profile-id` request header. That header is optional in general and gives the user profile ID that a request is attributed to.